**Q: My understanding is that `coworkEgressAllowedHosts` is being retired in Claude Desktop on 3P. What's the deadline for moving to `allowedEgressHosts`?**

No deadline exists. The earlier `cowork...` names of the six renamed managed-configuration keys have no end date. From Claude Desktop 19.28495.0 on, the app reads both names, so `coworkEgressAllowedHosts` and `allowedEgressHosts` each work on a current device.

The real constraint runs the other way. Versions before 19.28495.0 need the earlier names, for example `coworkEgressAllowedHosts` in place of `allowedEgressHosts`, or `coworkVmDiskSizeGB` in place of `workspaceVmDiskSizeGB`.

When you troubleshoot, expect the diagnostic report to show the earlier names of these keys.